**Q: In my Claude for Government poller I save the newest timestamp I saw and start from there next time. Is that right?**

Almost, but it can miss events. In the Claude for Government Compliance API an event can reach the feed after a newer one, so set your watermark (the saved start time for the next run) to one hour before the newest `created_at` you saw. A typical run requests `since=<watermark>` and forwards every event. While `has_more` is true, it fetches the next page with `after_id` set to the previous response's `last_id`. Advance the watermark only after `has_more` is false and all pages are drained. The overlap will return some events again, so deduplicate on each event's `id`.